**Why preserved-thinking evidence cannot be cleaned up**

On Claude models with preserved thinking (Claude Fable 5.2, Mythos 5.2, Fable 5.1, Mythos 5.1, Opus 5.5 and later, Sonnet 5.5 and later, and Haiku 5.5), the `signature` on a `thinking` block records the conversation that produced it: the `system` prompt, the `tools` and every earlier message. The Claude API recomputes that record when the transcript returns and requires a match. A *capture* is a saved copy of the request bodies an application sent, used to learn which edits break the match.

A capture is useful only while it is faithful, and three rules follow.

First, assistant turns are stored with their `thinking` blocks and `signature` values precisely as the API returned them.

Second, nothing is masked. The check compares bytes, so replacing a name with a placeholder is itself an edit and spoils the measurement. Every capture is therefore the real conversation as end users had it.

Third, one secret can remain inside the body. When a request uses the MCP connector, its tools belong to what the check compares, and the MCP server's `authorization_token` is replayed as the application sent it. The remedy is to record with a test-scoped token and rotate that token afterwards.

Since the content cannot be sanitized, protection comes from how the files are handled. Store them outside the repository, or make version control ignore them. Commit neither the captures nor an eval set built from them. Run the analysis scripts on a machine that is allowed to hold the data, and delete the files when the investigation ends.